**Checking whether an MCP tool has an app without running it**

A review script can learn whether an MCP tool carries a UI widget, and see that MCP App's security posture, with no tool call taking place. Exit status `0` means an app exists and `2` means none does, so steps placed after `&&` are skipped for tools with no app. The details arrive as one line of JSON on stdout. The MCP Inspector CLI provides this through `--app-info`:

```bash
mcp-inspector --cli --transport http --server-url https://example.com/mcp \
  --method tools/call --tool-name <tool> --app-info --advertise-apps
```